Jane tells the help desk that her company login no longer appears when she enters j.doe@ on the Claude sign-in page. Mail to j.doe@ and jane.doe@ reaches the same inbox, so she considers them identical.

Her company uses split domains, which route one domain through several identity providers (SSO applications). The feature is in beta for parent organizations enrolled in centralized management, on Enterprise plans and Claude Platform. Her provider is set to "Only people in its SCIM directory", the directory being the users and groups that it syncs.

Under that option, a person's email address in Claude must be the one that the directory lists. Capitalization is ignored, so Jane.Doe@ matches jane.doe@. A different alias for the same mailbox doesn't match. The directory lists jane.doe@, so j.doe@ is treated as unlisted. The help desk should compare her Claude address with the directory entry.